Never handling a static API key is the outcome Anthropic claims for developers who build with the Claude Platform, provided they use two mechanisms. For an interactive session, the developer runs:

```
ant auth login
```

For a workload, the mechanism is Workload Identity Federation (WIF), which became generally available on June 17, 2026 and lets the workload authenticate with an identity it already has.